The widest model choice and Managed Agents support sit on different AWS routes when it comes to preserved thinking, the feature controlling Claude's use of reasoning returned from prior turns. For all nine models, including Claude Mythos 5.2, the route is Amazon Bedrock (bedrock-runtime), with the Messages API only. For Managed Agents alongside the Messages API, it is Claude Platform on AWS, with seven models. The narrowest, at four models and the Messages API alone, is Amazon Bedrock.